**Q: Claude keeps using our old project name in Slack. Should I just tell it to clean up its memory?**

A vague request like "clean up your memory" makes Claude guess what's stale, so be specific instead. Claude Tag decides for itself what to save to a Slack channel's memory, so begin by asking to see what it kept:

```text
@Claude what do you remember about this channel?
```

Once you spot the outdated item, name that particular entry:

```text
@Claude that's outdated — forget the entry about the old project name.
```

With the entry named, Claude knows exactly what to forget and doesn't have to guess.